**Does brokered Entra sign-in in Claude Desktop on 3P work on Linux?**

No. Brokered sign-in is offered on Windows and macOS only. It relies on an OS identity broker, meaning a Microsoft sign-in component at the operating-system level, and Linux has none. Windows supplies Web Account Manager, while macOS gets the broker from Intune Company Portal together with the Microsoft Enterprise SSO plug-in. What a Linux user sees depends on the feature. Inference sign-in flows (Foundry, gateway, Amazon Bedrock and Workforce Identity) show an error by default that names the browser flow as the alternative, whereas managed MCP servers and the local Microsoft 365 connector fall back to the system browser.